**The `char_begin` ack as the way to accept or decline a folder push**

The ack to `char_begin` is how a Hardware Buddy device accepts a folder push, the transfer of a dropped folder from the Claude desktop app over Bluetooth LE. A device that takes the files replies as follows:

```
{"ack":"char_begin","ok":true}
```

A device that doesn't want pushed files simply doesn't ack `char_begin`. The desktop app then times out after a few seconds and tells the user that the push failed.